**Which Claude models let me dial effort up or down between messages while my cached prompt stays valid?**

The mechanism is a per-message `output_config`, which changes the effort level mid-conversation and preserves the prompt cache. Claude Fable 5.1 and Claude Opus 5.5 support it. Claude Sonnet 5.6, Claude Haiku 5.5 and Claude Opus 5 support it too, on supported platforms, so check the platform you deploy on.

One combination fails. When a request to Claude Haiku 5.5 or Claude Opus 5 carries `thinking: {"type": "disabled"}`, a per-message change of effort level comes back as a 400 error. To vary effort by turn on those two models, use adaptive thinking by omitting the `thinking` field or sending `thinking: {"type": "adaptive"}`.